"Define success criteria and build evaluations" is a page in the Claude documentation that offers tips and guidance on setting success criteria and building evaluations, meaning empirical tests against those criteria. It serves developers who are not yet ready for prompt engineering. Anyone who lacks defined success criteria, empirical tests or a first draft prompt should spend time establishing those before trying to improve a Claude prompt.